A front-end developer is designing the screen users see when connecting a remote tool fails. Her draft shows whatever error text comes back from the sign-in redirect, on the theory that a failed login needs no verification.

In Model Context Protocol (MCP) authorization, which covers HTTP-based transports, error responses get the same issuer check as successful ones. Before opening the browser, the MCP client records the `issuer` from the validated authorization server metadata. When the response returns, it validates the `iss` value against that issuer without normalizing either one, and it rejects a response lacking `iss` if the authorization server advertises support for it.

If that check fails on an error response, the client must not act on the error and must not display it. Her callback handler therefore has to validate `iss` first and pass the error to the screen only after the check succeeds.